**I'm new to buying software for our team. Can't I just search the web to see whether our AI and software contracts are overpriced, instead of adding something like Tropic to Claude?**

Tropic argues that you can't. Its Claude marketplace listing makes the case in these words: "Software + AI pricing isn't public, so searching the internet won't tell you if you're overpaying. Tropic will." The reasoning is that the prices buyers pay for software and AI aren't published, so a web search won't settle the question. Tropic offers its own data as the alternative, saying that once connected to Claude it lets you benchmark your pricing against $18B+ in verified technology transactions. That is the vendor's claim about its own product.